# Worked Example: CoCounsel Legal Alongside Another AI Tool in Claude

**Situation.** A hypothetical firm enables the Thomson Reuters CoCounsel Legal connector in Claude, which supplies five tools: `start_cocounsel_chat`, `ask_cocounsel`, `upload_file`, `list_cocounsel_files`, and `get_cocounsel_output`. The same environment has a model context protocol (MCP) connection to a third-party service that exists mainly to draft tax memos with AI, and that connection is set to "always allow." The connector's Usage Terms, the terms on its listing page, bear on this setup in four ways.

**1. Classify the second service.** A "Professional AI Tool" is a third-party application or service whose primary purpose is to use artificial intelligence for legal, audit, tax, compliance, or accounting research, analysis, drafting, summarization, automation, or similar tasks. AI drafting for tax work fits that definition.

**2. Classify the output.** Suppose a response obtained through the connector contains Thomson Reuters content. That output remains Thomson Reuters content, subject to the Usage Terms and the firm's CoCounsel Legal agreement with Thomson Reuters. The firm gains no extra rights by reaching it through the connector and may use it only for ordinary internal business purposes.

**3. Check the route.** The firm must not provide or make that content available to another Professional AI Tool. An MCP connection is no exception, because the prohibition covers direct sharing and sharing through any tool, agent, model, or interface, with MCP named explicitly.

**4. Assign responsibility.** Configuration falls to the user. If the "always allow" setting would let Thomson Reuters content reach the tax drafting service, the firm cannot rely on it, and the same holds for an "auto-approve" setting. The environment must be configured so that the content is neither routed nor exposed to that service.